**Sorting OAuth values by depth for a Managed Agents vault (Ruby)**

An access token, a refresh token and a client secret each land at a different depth when Ruby code stores them in a Claude Managed Agents vault (beta). The client secret is deepest: `client_secret` sits in `token_endpoint_auth`, beside a `type` such as `"client_secret_post"`. One level out, `refresh` contains that hash along with `refresh_token`, `scope`, `client_id` and `token_endpoint`. The outermost hash, `auth`, contains `refresh` plus `access_token`, `expires_at`, `mcp_server_url` and `type`. This layout is the `mcp_oauth` credential, passed as `auth:` to `client.beta.vaults.credentials.create`.